Handing a container nothing but its session's secret is the job of a script that runs for every claimed work item. It takes the per-session `secret` off stdin, rejects any item without one, and launches an attached `--rm` container, with extra `docker run` flags coming from `SANDBOX_DOCKER_RUN_ARGS`. In Anthropic's claude-quickstarts docker-memory demo that script is `on-work.sh`, invoked by `ant beta:worker poll --on-work on-work.sh`, which `start.sh` execs with the key from `.env` and the environment ID from `claude-lock.json`.